**I'm new to Claude plugins. If I want an answer pulled from the current web with sources I can check, does the Oxylabs one have something for that?**

Yes, the part to look at is `oxylabs-web-research`, a component of the Oxylabs Web API plugin that Oxylabs makes for the Claude marketplace. It answers a question from live web sources and provides citations. The work happens in two steps through the Oxylabs Web API: it searches first, then reads the pages. Results from the search step are ranked for the target country, and in the reading step full pages are read as clean Markdown. The plugin's other component, `oxylabs-web-api`, covers searching and page reading, whereas `oxylabs-web-research` is the one described as producing a cited answer.